`effort`, when omitted from a Messages API request to Claude Opus 4.8 or Claude Opus 4.7, falls back to the API default of `high`. That sits below `xhigh`, the recommended start for coding and agentic work on both models. Any level other than `high` must be sent, and the sent value overrides the default, as in this Python SDK call:

```python
client = anthropic.Anthropic()

response = client.messages.create(
    model="claude-opus-4-7",
    max_tokens=4096,
    messages=[{"role": "user", "content": "Find the bug in this retry loop"}],
    output_config={"effort": "xhigh"},
)
```

The example keeps `max_tokens` small, but real work at `xhigh` needs a large limit.